`response=$(curl -s ...)` captures a non-streaming Claude Messages API reply in a shell variable. The request runs once, and each field is then read by piping the variable into `jq` with a filter, in the form `echo "$response" | jq -r '<filter>'`. The `-r` option removes the JSON quotes from what `jq` prints.

```bash
response=$(curl -s https://api.anthropic.com/v1/messages \
  -H "Content-Type: application/json" \
  -H "x-api-key: $ANTHROPIC_API_KEY" \
  -H "anthropic-version: 2026-10-21" \
  -d '{"model":"claude-opus-5-6","max_tokens":16000,"messages":[{"role":"user","content":"Hello"}]}')

echo "$response" | jq -r '.stop_reason'
```